Questions about opening times and dog-grooming prices keep turning up under Sana's videos and posts, scattered across half a dozen apps. Some get missed for days, and a few are junk that she would prefer to hide.

In the Windsor.ai for Local Business plugin, listed in the Claude marketplace, one command collects them:

```
/comment-inbox
```

It gathers Instagram, TikTok, YouTube, Facebook Page and LinkedIn Page comments, along with Threads replies, that have no answer from the account. The comments come with drafted replies, and they are posted or hidden after the user approves. Sana can run `/comment-inbox` in Claude, review the drafted answers to her customers' pricing questions, approve the ones she likes, and approve hiding the junk. The posting and hiding both wait for her approval.